A utility on your own laptop prompts for a Claude API key, and you are its only user. The fitting credential is one linked to you, so set **Linked account** to yourself when you create the Developer API key in the Claude Console. You can have it work in one workspace, or across the workspaces where your role permits API use. What you end up with is called a personal key.